**How does Claude Cowork get access to the tools I use?**

*I'd like Claude to work with our systems directly when I document SOX controls, but I'm a bit wary of opening everything up at once. How does that work, and who decides what it can reach?*

In Claude Cowork, you add a connector for each tool you want Claude to use. A connector is what links Claude to one of your systems so that it can work with that system directly, and Claude is more powerful when it can do so. The decision about reach stays with you: you control permissions and access, and you choose the tools by choosing which connectors to add.